Filling in a form, taking a screenshot, testing a site, scraping pages and extracting data, browsing, and automating a web workflow are all jobs that involve a website or web app. One listing in the Claude plugin marketplace names each of these jobs as a reason to use its plugin, and it recommends the plugin for any task where a website or web app is involved. That plugin is Browser Use, which gives Claude a real browser.